A Claude Cowork plugin that keeps some subagent definitions in an extra folder can declare both locations in its manifest:

```json
{
  "agents": ["./agents", "./specialized-agents"]
}
```

Auto-discovery continues to apply, because a declared location adds to it instead of taking its place. The keys `commands`, `hooks` and `mcpServers` serve the same purpose for the other component types. Anthropic's create-cowork-plugin skill calls these `plugin.json` entries custom component paths.